**Q: Will I see how a quoted total was worked out, or just the final figure?**

A: The proposal-builder skill in Anthropic's small-business plugin tells Claude to state the arithmetic. It starts from a comparable, a similar past job, and adjusts for what differs. The skill's own example takes a per-unit price, multiplies it by the new quantity and adds an allowance for harder access:

```
Comparable: Fairmount Commercial, Mar 2026 — 4 rooftop units, same scope.
            USD 14,200 total, USD 3,550 per unit.

This job:   5 units, one on a lower roof with harder access.
            5 x USD 3,550 = USD 17,750
            + USD 900 access allowance for the lower roof unit
            = USD 18,650
```

The purpose is that the owner reads the working and either agrees or adjusts one number.